Three journal entry steps, two reconciliations and one income statement make up a sample close for `2024-12`. Accounts payable accruals come from `/journal-entry ap-accrual 2024-12`, prepaid amortization from `/journal-entry prepaid 2024-12`, and depreciation from `/journal-entry fixed-assets 2024-12`. Bank accounts are then reconciled with `/reconciliation cash 2024-12` and the accounts receivable subledger with `/reconciliation accounts-receivable 2024-12`. Last, `/income-statement monthly 2024-12` generates the profit and loss statement with flux analysis. This sequence is the month-end close example in the README of Anthropic's Finance & Accounting plugin.